`"user_source_disabled"` and `"remote_settings_unknowable"` are values of `skip_reason`, the attribute of Claude Code's `claude_code.retention_sweep` OpenTelemetry event (v2.1.227 or later) that says why the retention cleanup sweep was paused. `"user_source_disabled"` means user settings are excluded, for example through the `--setting-sources` flag or the SDK's `settingSources` option, and no enabled source supplies `cleanupPeriodDays`. `"remote_settings_unknowable"` means a session in Claude Desktop's Code tab on a third-party deployment asked for server-managed settings and received no usable response, so `cleanupPeriodDays` may have a value that Claude Code can't see.